`static_bearer` is the vault credential type in Claude Managed Agents (beta) for MCP servers that accept a fixed bearer token, such as an API key or a personal access token. It needs no refresh flow. In the Python SDK, with `vault` as the end user's existing vault:

```python
bearer_credential = client.beta.vaults.credentials.create(
    vault_id=vault.id,
    display_name="Linear API key",
    auth={
        "type": "static_bearer",
        "mcp_server_url": "https://mcp.linear.app/mcp",
        "token": "lin_api_your_linear_key",
    },
)
```